Two teams at a retail chain on Claude Enterprise each wrote a script that reads Plugin data, and both scheduled theirs for 6 a.m. Lena, who owns the script that checks which members each Plugin is for, assumed she had a request allowance to herself.

She does not. List Plugin Installation Settings (`GET /v1/organizations/plugins/{plugin_id}/installation_settings`) has a rate limit of 300 requests per minute for the organization the key was created in. If the key has no organization of its own, the limit applies to the parent organization. All Plugins API `GET` and validation requests share those 300 requests.

Both scripts use keys created in the same organization, so their calls count together even when they hit different Plugins API paths. Lena can stagger the schedules or pace both jobs to stay within 300 requests per minute combined.